`Proxy-Authorization` is a header that some corporate egress proxies require, and a Claude Code self-hosted runner can add it to each connection it opens to the proxy. The runner is the program that executes cloud sessions on your hosts. One restriction applies: the runner's `--proxy-authorization-command` and `--proxy-authorization-file` flags can't be combined with `--agent-proxy-url`, the flag for a self-hosted Agent Proxy. Self-hosted environments are off by default and in public beta on Team and Enterprise plans.